A site reliability engineer asks what happens if someone breaks into a production server and copies its secrets to another machine. She also notices that on-call staff still sign in with codes sent by text message.

According to Anthropic's Zero Trust for AI Agents guide, credentials for production systems and sensitive internal tools should be bound to attested hardware, so that stolen credential material cannot be exported from a compromised host. This applies to calls between production services as well as to human-to-service calls. For the on-call staff, phishing-resistant two-factor authentication (2FA) using FIDO2 or passkeys should be the default wherever human authentication is in the loop. The texted codes have to be replaced, because the guide says SMS-based codes do not meet its Foundation bar.